An apartment-maintenance ticket router built on Claude just got much cheaper in its newest experiment, and the developer's script automatically tagged that version as the winner for being last.

Recency and price do not decide it. In an eval hill-climb, where a Claude app is changed and rescored on a fixed eval each round, `best` follows the test score. The example status table shows the case:

| round | change | test | train | $/run |
|---|---|---|---|---|
| 1 | when-to-search rule | 0.70 | 0.73 | $2.97 |
| 2 | `effort=medium` | 0.68 | 0.71 | $1.40 |

Round 2 is both the latest and the cheapest, yet round 1 stays best because 0.70 beats 0.68 on test. His script should change `best` in `_state.json`, the loop's state file, only when a round's test score beats the current best.